An effort sweep means testing effort levels, which control how deeply the model thinks, against your own evals. Run a fresh one when migrating Messages API code from Claude Opus 4.8 to Claude Fable 5.2 rather than reusing a setting tuned for the older model. The migration also includes the Claude Opus 5 checklist, worked through with a different starting model ID:

```text
replace: claude-opus-4-8
with:    claude-fable-5-2
```

Where the Claude Opus 4.8 guidance and the Claude Opus 5 guidance differ, follow the Claude Opus 4.8 guidance.